An approved Model Context Protocol (MCP) group may need repositories, permissions, email, meetings and other resources set up for it. The project also has GitHub work to do: repositories to create and configure, teams and access to manage, and common administrative tasks to automate. These two kinds of work, called group setup and GitHub administration, are both in scope for the MCP Infrastructure Working Group.